**How long does a Claude bash tool session stay open before Anthropic closes it? I need to know so I can plan around idle periods.**

Anthropic doesn't hold the session, so the Claude API doesn't close it. The API is stateless, and nothing about your shell session travels between requests. The bash tool (`bash_20250124`) is a client tool: Claude requests commands, and the bash process that runs them belongs to your application.

That leaves the lifecycle to you. Your application decides when the bash session starts, how long it lives and when to restart it. Handling idle periods is therefore a matter for your own code, which can keep the process alive between requests or shut it down and start another.